A social media coordinator made a batch of creatives in an online design tool last week and now has to hand one to a print vendor. He would like to see what he saved and pull a file down without hunting through a browser. The Designs commands of the QuickDesign CLI (`@quickdesign/cli`) list, fetch, download or archive a user's saved creatives, talking directly to PostgREST.

QuickDesign's quickstart exports the `QUICKDESIGN_SUPABASE_ANON_KEY` environment variable first, then lists ten designs and downloads one by its id:

```bash
export QUICKDESIGN_SUPABASE_ANON_KEY="<your supabase anon key>"
quickdesign design list --limit 10
quickdesign design download <id> -o ./out.jpg
```

That variable holds the Supabase API key used by the `design` subcommands. A production default ships in the binary, and the variable overrides it, for example after a key rotation.